**Can my Analytics API key also manage members?**

*I've got an Analytics API key for our Claude Enterprise org. Since it's technically an admin key, I should be able to use it for member and invite endpoints too, right?*

Not with the analytics scope alone. You're correct that an Analytics API key is a kind of admin key: it's an Enterprise Admin API key, created in claude.ai, that carries the `read:analytics` scope. That scope is good for two APIs, the Claude Enterprise Analytics API and the Usage and Cost Analytics API.

Admin API endpoints, including the ones for members and invites, require an Enterprise Admin API key to have other scopes. Check the list of Enterprise Admin API key scopes to see which ones the endpoints you want call for.